**Briefing: Management Meeting Invitations in the process-letter Skill**

Management meeting logistics are one of the areas handled by process-letter, a skill in the Investment Banking plugin in Anthropic's GitHub repository anthropics/financial-services. The skill drafts process letters and bid instructions for sell-side M&A processes, and it also covers instructions for the initial indication of interest (IOI) and final bid procedures.

The management meeting invitation, which sets the logistics for in-person management presentations, is one of four letter types that the skill recognizes. The others are the initial process letter, which goes out with the teaser or Confidential Information Memorandum (CIM) to outline the process and IOI requirements; the IOI instructions, which hold the specific requirements for first-round indications; and the second round or final bid letter, which explains how to submit binding offers after diligence.

An invitation has six parts:

- **Logistics** gives the date, time, location (or video link) and duration.
- **Attendees** names who from the company will present and who from the buyer should attend.
- **Agenda** follows the typical management presentation: overview, financials, operations, growth and Q&A.
- **Ground rules** cover no recording, confidentiality and the format for questions.
- **Materials** states what will be distributed, namely the presentation deck and data room access.
- **Follow-up** describes the process for submitting additional questions after the meeting.